**What a healthy tunnel connection looks like on Kubernetes**

Suppose a Claude Enterprise MCP tunnel has a route named `docs`, and you want to know whether the freshly deployed stack has connected properly. You expect all gateway pods to be ready, the tunnel client to have been accepted with your routes, and no capacity message in its log. In concrete output, that means each gateway pod reads `2/2` in the `READY` column, `docs` is named in the `tunnel-client` log's `relay authenticated` lines, and a search of the same log for `at capacity` finds nothing.